**Q: My CI job stores the new agent's ID with `$(ant beta:agents create ... --transform id)`, but the variable has literal quote marks in it. Should I strip them with `tr`?**

No stripping is needed. Add `-r` (long form `--raw-output`) next to `--transform`. In Anthropic's `ant` CLI for the Claude API, `--transform id` picks the `id` field with a GJSON path, and `-r` prints the result unquoted when it is a string, with the same semantics as in `jq`. Together they yield a clean scalar for command substitution:

```sh
AGENT_ID=$(ant beta:agents create --name "My Agent" --model '{id: claude-sonnet-5-6}' \
  --transform id -r)
```

`$AGENT_ID` can then go straight into a later call to the beta agents resource, such as `ant beta:agents retrieve --agent-id "$AGENT_ID"`.